**Q: I need to line up request latency across several hosts running the Claude Agent SDK for TypeScript. Which fields on the result help with that?**

Use `user_message_uuid` and `request_sent_wall_ms`. Version 0.3.216 of the TypeScript SDK added both fields to the success result message specifically for cross-host request-latency correlation. Two conditions apply. First, they were added to the success result message, so that is the message to read them from. Second, both are optional, which means your correlation code should tolerate a success result in which either one is missing. They require version 0.3.216 or a later release.